**Comparison: three ways government buyers pay for Claude**

Anthropic's Claude reaches government customers under several billing models. The table sets three of them side by side, together with their current status under FedRAMP, a certification for cloud services.

| | Claude for Government | Claude Enterprise | Claude on Amazon Bedrock or Google Cloud Vertex AI |
|---|---|---|---|
| Usage charges | Prepaid, in fixed increments | Billed separately at standard API rates | Typically pay-per-token at standard Bedrock or Vertex AI pricing |
| Seat fee | None | $20 per seat per month, billed annually | Ask the cloud account team about pricing and commitments |
| Seat minimum | None | 20 seats | Ask the cloud account team about pricing and commitments |
| Option when FedRAMP is required | Yes | No | Yes, through Bedrock in AWS GovCloud or Vertex AI with Assured Workloads |

Claude for Government also has a hard not-to-exceed cap, and buyers get its pricing by contacting Anthropic sales. On Bedrock and Vertex AI, Claude runs as a managed service and the bill comes from the cloud provider, so the AWS or Google Cloud account team supplies the pricing and commitment requirements.

AWS billing alone says nothing about authorization. Claude Enterprise can be bought on AWS Marketplace, as can Claude Platform on AWS, which is the Claude API with AWS billing. Both lack FedRAMP authorization, and a Marketplace purchase does not alter that. Anthropic states that customers requiring FedRAMP compliance must use Claude for Government or access Claude models through the authorized cloud providers, namely Bedrock in AWS GovCloud or Vertex AI with Assured Workloads.